# Anatomy of a custom tool in the TypeScript Claude Agent SDK

A custom tool is a function of your own that Claude can call during a conversation. In TypeScript it is built from three imports: `tool` and `createSdkMcpServer` from `@anthropic-ai/claude-agent-sdk`, and `z` from `zod`.

The `tool()` helper takes four arguments in a fixed order: the name, the description, the Zod input schema, and the async handler.

```typescript
import { tool, createSdkMcpServer } from "@anthropic-ai/claude-agent-sdk";
import { z } from "zod";

const convert = tool(
  "convert_units",
  "Convert a value from one unit to another",
  {
    unit_type: z.enum(["length", "temperature", "weight"]).describe("Category of unit"),
    from_unit: z.string().describe("Unit to convert from, e.g. kilometers, fahrenheit, pounds"),
    to_unit: z.string().describe("Unit to convert to"),
    value: z.number().describe("Value to convert")
  },
  async (args) => {
    const result = args.value * 0.621371; // simplified: kilometers to miles only
    return {
      content: [
        {
          type: "text",
          text: `${args.value} ${args.from_unit} = ${result.toFixed(4)} ${args.to_unit}`
        }
      ]
    };
  }
);

const converterServer = createSdkMcpServer({
  name: "converter",
  version: "1.0.0",
  tools: [convert]
});
```

The schema states what each parameter may hold. `z.enum()` limits `unit_type` to three values, `z.string()` accepts text, and `z.number()` accepts a number. Each `.describe()` call attaches a description that Claude sees for that field.

On success the handler returns an object whose `content` property is an array of blocks. Here the array has a single text block, with the converted figure formatted to four decimal places by `toFixed(4)`.

A defined tool still has to be registered before Claude can call it. `createSdkMcpServer` wraps it in an in-process MCP (Model Context Protocol) server that has a name, a version and a `tools` list. That server object is what gets passed to `query`, the SDK function that sends a prompt to Claude.